# Comparing Claude Code's stream timeouts on Amazon Bedrock and the direct Anthropic API

Teams that move Claude Code from the direct Anthropic API to Amazon Bedrock get different behavior from the timers that abort quiet streams.

**First-byte deadline.** This timer aborts a request when response headers never arrive. On the direct API and on Claude Platform on AWS it runs by default, even through an HTTPS proxy, unless `ANTHROPIC_BASE_URL` or `ANTHROPIC_AWS_BASE_URL` routes requests through a gateway. On Bedrock you opt in:

```bash
export CLAUDE_ENABLE_BYTE_WATCHDOG_BEDROCK=1
```

The first attempt's default wait starts at 180 seconds on the direct API and 300 seconds on Bedrock or Claude Platform on AWS, and grows by one second per 32KB of request body. A 320KB body adds 10 seconds, giving 190 seconds on the direct API and 310 on opted-in Bedrock.

**Byte-level watchdog.** This timer aborts a stream when no bytes arrive, keep-alive pings included. It runs on the direct API, Claude Platform on AWS, and gateway connections such as a custom `ANTHROPIC_BASE_URL`. On Bedrock, the variable above enables it for `vnd.amazon.eventstream` responses.

**Event-level watchdog.** This timer aborts when no response events parse. On the direct API, arriving bytes and pings also reset it for a limited period without a parsed event, about five minutes when bytes land at least every 10 seconds. (A Claude apps gateway's 15-second pings get about 7.5 minutes, so a pings-only stream there lasts about 12.5 minutes at the default timeout.) Bedrock is excluded from this reset, even with the byte-level watchdog enabled.

**Other clouds.** Google Cloud's Agent Platform and Microsoft Foundry run neither the first-byte deadline nor the byte-level watchdog.